Timeouts and missing progress indication are things to plan against on Claude Opus 5.6 when the previous model was Claude Opus 5.5, 5, 4.8, 4.7, 4.6, 4.5, 4.1, Claude Sonnet 5.5, or Claude Sonnet 5. Three kinds of Messages API integration need this work. One has a client that waits for text, another streams summaries, and the third uses LiteLLM.